Prompting techniques for Claude are the methods used to improve a prompt during prompt engineering. They include clarity, examples, XML structuring, role prompting, thinking, and prompt chaining. All of them are covered on the "Prompting best practices" page in the Claude documentation, which is the place to learn how each technique is applied.